**Q: I saw a Firebase entry in the Claude plugin marketplace. What does it actually do?**

The Firebase plugin, listed at claude.com/marketplace/plugins/firebase, is a Google Firebase MCP integration. It connects Claude Code directly to Google Firebase, so a developer can build and manage a Firebase backend from the development workflow they already use. The listing names five areas that the plugin manages: Firestore databases, authentication, cloud functions, hosting and storage. After installation, Claude Code has access to Firebase tools automatically, and you can ask for things in plain language, such as "Show me the latest Cloud Functions logs".